# Limit errors in the Claude Tag API

The beta Claude Tag organization API on platform.claude.com reports four different capacity problems, and all four arrive with HTTP status 400. The status code alone therefore cannot tell them apart. A client has to read `error_code`, the string that names the cause, to learn which limit was reached and what it applies to.

The broadest is `bundle_limit_exceeded`. It concerns the organization as a whole, which has reached the limit on Bundles. A Bundle is the Claude Tag object that holds Bundle Domains and grants access to repositories.

One level down, `domain_limit_exceeded` concerns a single Bundle, which already holds as many Bundle Domains as it can. This code has a restriction on when it appears: only a create returns it.

The remaining two codes apply to updates that add an entry. With `plugin_limit_exceeded`, the update adds an entry and the list would then hold more distinct entries than the limit. The word "distinct" matters, because the count is of different entries. With `repository_limit_exceeded`, the update adds an entry and either the request or the Bundle would hold more than the limit, so two things are measured against it.

Each error carries a `details` object. For these four, the types are `BetaBundleLimitExceededErrorDetails`, `BetaDomainLimitExceededErrorDetails`, `BetaPluginLimitExceededErrorDetails` and `BetaRepositoryLimitExceededErrorDetails`. Every one of them has a single field, `error_code`, which repeats the code. None of them lists the entries involved.